**Q: I've done the C++/CLI wrapper dance for Zoom on Windows before. For a Qt desktop app on Linux, am I right that the app just talks to the SDK with nothing in between?**

Yes. The Linux Qt architecture in the Zoom plugin's SDK wrappers guide has two layers joined by direct C++ calls. On top is the Qt application, written in C++, with its interface built in Qt Widgets or QML and its events handled through signals and slots. Below it is the native Zoom SDK library, `libvideosdk.so`. That library takes care of video and audio processing as well as network communication.